Identity token reuse in Claude Tag's Federated agent access depends on the connection type. For a gateway, Claude reuses a token for a session's requests to that same gateway for about five minutes, or until the gateway answers 401 to it. A busy session can have many tokens in use at the same time. The AWS role, Google Cloud identity, and authorization server types use a token for a single exchange.